**Decision guide: which embedding model for Claude tool search?**

Client-side semantic tool search lets Claude look up tools on demand instead of receiving every definition in its context. Because this kind of search matches on meaning and not on keywords, each tool definition needs an embedding, a vector that captures what the tool is for. An embedding model produces those vectors from a readable text version of each JSON definition. The Python recipe "Tool search with embeddings" in the Claude Cookbook uses SentenceTransformer's all-MiniLM-L6-v2:

```python
from sentence_transformers import SentenceTransformer

embedding_model = SentenceTransformer("sentence-transformers/all-MiniLM-L6-v2")
```

**Is speed or size a priority?** all-MiniLM-L6-v2 is lightweight and fast. Its vectors have only 384 dimensions, while larger models use 768 or more. The recipe's 8-tool weather and finance library becomes a NumPy array of shape `(8, 384)`, which is one 384-number row for each tool.

**Should embedding avoid API calls?** This model runs locally, so encoding tools and queries requires no API request. It is downloaded from HuggingFace the first time it is used.

**Is it good enough?** The recipe treats all-MiniLM-L6-v2 as sufficient for tool search, which makes it a sound starting point.

**Is better accuracy needed?** Larger models are the thing to experiment with in that case. The trade is a heavier model with longer vectors.

The embedding model is a separate component from Claude. In the recipe, `claude-sonnet-5-5` is called through the `anthropic` Python client and writes the search requests, while all-MiniLM-L6-v2 only converts text into vectors.